For doing keyword research inside Claude, the Claude marketplace lists a plugin from Markifact. Its listing describes it with the line "Research keywords in Claude," and the research itself runs through Markifact's Keyword Research MCP, which brings keyword data into the conversation. The plugin's name is Keyword Research by Markifact.